**Question:** I keep typing the same long inbox-cleanup request into Claude in Chrome. Can I save it somehow?

**Answer:** Yes. Once a workflow succeeds, or you notice you're repeating a request, ask Claude to save it as a skill, which Claude follows the next time. After that, type `/` to select the skill and trigger the workflow right away instead of retyping the instructions. There is one exception based on which interface you have: if your Claude in Chrome extension still shows the classic side panel, you save the workflow as a shortcut instead. Shortcuts can be made by recording a workflow, converting a conversation, or saving a prompt you've already sent.